`cma-filesync` is a container image required by self-hosted Claude Managed Agents deployments on Kubernetes that use the Files API to copy files in and out of sandboxes. In those deployments, sandbox pods can't start when the image is missing. Every upgrade therefore includes building `cma-filesync` from the new release's archive and pushing it.